# How to plan user profile and workspace work in the Anthropic Ruby SDK

Between 1.68.0 and 1.71.0, anthropic-sdk-ruby extended user profiles and workspace handling one step at a time. Match each task to its release before writing code.

**Step 1: list profiles alphabetically.** Sorting the user profile list with `order_by=name` was added in 1.68.0 (2026-09-01), as was the `external_user_onboarded_at` field.

**Step 2: use external user details.** Version 1.70.0 (2026-09-10) added `external_user_details` to user profiles and the `user-profiles-2026-09-04` beta value.

**Step 3: tell the two `workspace_id` additions apart.** The name was introduced twice. In 1.69.0 (2026-09-04) it arrived as a request option for multi-workspace credentials. In 1.71.0 (2026-09-15) it arrived as a parameter on the user profiles methods. Code that passes the parameter to those methods needs 1.71.0.

**Step 4: choose the version.** All three steps are covered by 1.71.0.

**Step 5: review what else the upgrade includes.** Moving from before 1.68.0 up to 1.71.0 also brings these additions:

- From 1.68.0, organization compliance settings in the Admin API and pagination for organization rate limit list endpoints.
- From 1.69.0, usage reports broken down by Claude Tag category and by user.
- From 1.71.0, a `proxy` option on the client and `url_sources` on the web fetch tool.
- From 1.71.0 in beta, the compaction parameter, signed compaction blocks, and `thinking_mismatch_allowed` entries in `input_transformations`.